`tool_choice` is one of four items to verify when Claude's prompt cache behaves unexpectedly; the others are image usage, the thinking configuration and `output_config.effort`. All four should remain consistent between calls that are meant to share a cached prefix. Changing `tool_choice` invalidates the cache, and so does a switch between having images anywhere in the prompt and having none. In either case a new cache entry has to be created.